Silent bugs in spreadsheet models come from hardcoded overrides more than from any other cause, so an audit should hunt for those overrides aggressively. The number-one ranking, and the instruction to Claude that follows from it, are the position of the audit-xls skill. Anthropic publishes that skill in the anthropics/financial-services repository, within the earnings-reviewer agent plugin.